**Same command, two laptops: my coworker got `anthropic` 0.1.0 and I got 0.0.something. What's different about my machine?**

Either your Rust toolchain or your project's `rust-version` setting is too old. Anthropic's official Rust SDK for the Claude API (in beta) begins at version 0.1.0 and requires Rust 1.94.1 or later. When `cargo add` lands on 0.0.x, you have a community crate with a different interface, so code written for the official SDK won't match it.

Fix it in this order. First take the wrong version out:

```bash
cargo remove anthropic
```

Next, update whichever is behind, the toolchain or `rust-version`. Then add the crate again and confirm that the version is 0.1.0 or higher:

```bash
cargo add anthropic
```